A backend developer at a small logistics company has been writing code with an AI assistant for months. She notices that she keeps improvising her process, and she wants a ready-made set of working habits that she can bring into those sessions.

One option is Matt Pocock's Skills, a plugin listed in the Claude marketplace at claude.com/marketplace/plugins/mattpocock-skills. The listing describes it as a collection of 21 composable agent skills, meaning skills that can be combined with one another. Their stated purpose is to embed real software engineering discipline into an AI-assisted workflow.

The listing's summary line names grilling, spec/ticket flows, TDD (test-driven development), code review and domain modelling among the areas covered. To begin, she would run `/setup-matt-pocock-skills` once in her repo and then call individual skills such as `/tdd` or `/code-review` when the work calls for them.